A DELETE request whose hostname contains an AWS region, `aws-external-anthropic.$AWS_REGION.api.aws`, and whose path is `/v1/sessions/$SESSION_ID` permanently removes a Managed Agents session. The workspace is named in a header, `anthropic-workspace-id: $ANTHROPIC_AWS_WORKSPACE_ID`, and two more headers set `anthropic-version` to `2026-10-21` and `anthropic-beta` to `managed-agents-2026-04-01`. This combination of host and headers is the form that the beta Delete Session endpoint takes on Claude Platform on AWS.